External storage can act as the handoff point between SPIRE's key rotation and the inline signing keys on an Anthropic federation issuer used for Claude API access. SPIRE Server sends its JWT signing keys there on each rotation, and you then refresh the issuer's inline keys with Anthropic's Admin API. No discovery endpoint has to be made public. The component doing the pushing is a BundlePublisher plugin, available as `k8s_configmap`, `aws_s3` or `gcp_cloudstorage`, and it needs this setting:

```text
format = "jwks"
```